A check of which subagent gets picked first loses its meaning once there is nothing left to route to. For that reason the "Single loop plan" of 2026-10-08 for the single-agent-loop-kit support-desk example rules out one eval as a way of comparing designs, though it leaves the file unchanged for as long as the router exists. The eval in question, 8 inputs without a runner, is `evals/routing_accuracy.jsonl`.